**Troubleshooting table in the scvi-tools spatial deconvolution reference**

The file `spatial_deconvolution.md` belongs to the scvi-tools skill of Anthropic's bio-research plugin, in the GitHub repository anthropics/knowledge-work-plugins. It contains a troubleshooting table for spatial transcriptomics analysis, which measures gene expression at defined spatial locations. The table lists five issues, each paired with a cause and a solution: few common genes, poor deconvolution, all spots assigned the same type, NaN proportions and slow training. Deconvolution here means estimating the cell type proportions at each spot using a single-cell reference.